Twelve tools come with a Claude Marketplace plugin built to keep Claude sessions on-brand. Three are named for brand material: `get-jasper-audiences`, `get-jasper-brand-voices` and `get-jasper-style-guides`. Two refer to agents: `get-jasper-agents` and `run-jasper-agent`. Four carry `geo` in their names: `get-jasper-geo-analyses`, `get-jasper-geo-run`, `get-jasper-geo-recommendations` and `get-jasper-geo-trends`. The last three are `generate-content`, `search-knowledge-base` and `upload-attachment`. This set of tools belongs to the Jasper plugin for Claude.